**Security review asks how we'd catch tampering with our Claude IP allowlist. What should I put in place?**

Three things.

Review the list before anyone turns the allowlist on. While it's off, a stolen credential can change the list through the Admin API (beta IP allowlist endpoints) from any address, and that list applies once someone turns the allowlist on.

Set up the Compliance API. Its Activity Feed records each range that a request adds or removes. Without it, a Claude Console organization has no record of who changed the list.

Monitor the monitor as well: a write can block the system that reads the feed, so raise an alert when that system gets a 403.